# Troubleshooting: a tunnel is missing from the List Tunnels results

**Applies to:** `GET /v1/tunnels` in the Claude API's Tunnels API, a research preview that may change without a deprecation period.

**Symptom:** A tunnel that you expect to see does not appear in the `data` array of the response.

**Check 1: Was the tunnel archived?** List Tunnels leaves archived tunnels out unless asked. The optional boolean query parameter `include_archived` controls this and defaults to false. Retry with it set:

```bash
curl "https://api.anthropic.com/v1/tunnels?include_archived=true" \
    -H 'anthropic-version: 2026-10-21' \
    -H 'anthropic-beta: mcp-tunnels-2026-06-22' \
    -H "Authorization: Bearer $ANTHROPIC_API_KEY"
```

**Check 2: Is it an older tunnel beyond the first page?** Results run from newest to oldest by `created_at`, and the default page size is 20. A call with no parameters therefore shows no more than the 20 most recently created tunnels that are not archived, and earlier ones fall on later pages. Set `limit` higher, up to its maximum of 1000, or follow the `next_page` cursor by passing it as the `page` query parameter until it is null.

**Check 3: Are the headers right?** The endpoint accepts `anthropic-version`, `anthropic-beta` and an optional `anthropic-workspace-id` string. Because `anthropic-beta` takes an array of values, a request that already sends other betas still has to include `mcp-tunnels-2026-06-22`, which the Tunnels API requires.